**Code review: customer-billed requests in a single-tenant deployment**

This change adds Linked billing (Claude Platform OAuth, currently in beta) to a Python service. The submitted code:

```python
token = store.get(customer_id)  # returns None when nothing is stored
client = anthropic.Anthropic(auth_token=token)
```

**Is the per-customer token the right tool?** Here, yes. The service is a single-tenant deployment running code we don't fully control, and a customer's OAuth access token can bill only that customer. Had all customer-billed traffic come from our own back end, I would have asked you to drop these credentials and bill as our operator service account.

**`auth_token=` is correct.** That is how the Anthropic Python SDK takes the customer's token in place of the service account's credential. If you add a raw HTTP path, use `Authorization` with a bearer token and no `x-api-key` header. For `ant` CLI scripts the variable is `ANTHROPIC_AUTH_TOKEN`.

**Blocking: `token` can be `None`.** With a null token the SDK might authenticate with our own credential and bill us. Please guard it:

```python
token = store.get(customer_id)
if not token:
    raise RuntimeError("No access token for this customer")
client = anthropic.Anthropic(auth_token=token)
```

**Blocking: nothing refreshes the token.** It lasts 1 hour at most. Our refreshing service has to POST a `refresh_token` grant as JSON to `https://auth.claude.com/v1/oauth/token`. The body carries `grant_type` set to `"refresh_token"`, `refresh_token`, `client_id`, `client_assertion_type` set to `"urn:ietf:params:oauth:client-assertion-type:jwt-bearer"`, and `client_assertion`, a JWT from our identity provider for the app's **Expected audience**. No SDK method exists for that host, so use `httpx2.post`; `httpx2` comes with the Python SDK.

**Follow-up: schedule relinking.** The code exchange at link time gave us the tokens and the connection ID, and it also started a clock. The refresh token expires at most 1 year after that exchange regardless of refreshes, so we must link the customer again before then.